**What does the `k12-check-for-understanding` skill actually make?**

It creates a Check for Understanding (CFU) for a math topic or standard that the teacher is about to teach or has just taught. The skill lives in Anthropic's GitHub repository anthropics/k12-teacher-skills. A CFU from this skill has two parts. The first is a set of 1–3 targeted formative items whose distractors, the wrong answer choices, come from documented student misconceptions. The second is a teacher guide that takes each likely student response and routes it to a specific next instructional step, so the teacher learns what a response reveals and what to do about it.